The QuickDesign skill ends its avatar-editing steps with a check on the output. After reading the rendered `nano-banana-2` edit for a UGC (user-generated content) video, Claude asks: "does this look like the user's selfie with a tweak, or like a fresh AI render of someone who resembles the user?" The skill counts the first as right. The second means the prompt was compose-style, asking for a new frame rather than a modification of the avatar photo.